**Worked example: going from one MCP server to two in Python**

A Claude Managed Agents agent (beta) can use several Model Context Protocol (MCP) servers at once. The starting point is a Python SDK agent with GitHub only, where `client` is the SDK client:

```python
agent = client.beta.agents.create(
    name="GitHub Assistant",
    model="claude-opus-5-6",
    mcp_servers=[
        {"type": "url", "name": "github", "url": "https://api.githubcopilot.com/mcp/"},
    ],
    tools=[
        {"type": "agent_toolset_20260401"},
        {"type": "mcp_toolset", "mcp_server_name": "github"},
    ],
)
```

Suppose the team also runs a wiki server at a placeholder address. Adding it takes two edits, one in each array:

```python
agent = client.beta.agents.create(
    name="GitHub Assistant",
    model="claude-opus-5-6",
    mcp_servers=[
        {"type": "url", "name": "github", "url": "https://api.githubcopilot.com/mcp/"},
        {"type": "url", "name": "wiki", "url": "https://wiki.example.com/mcp/"},
    ],
    tools=[
        {"type": "agent_toolset_20260401"},
        {"type": "mcp_toolset", "mcp_server_name": "github"},
        {"type": "mcp_toolset", "mcp_server_name": "wiki"},
    ],
)
```

Neither edit works alone. A `wiki` server with no toolset is an unreferenced server, and a `wiki` toolset with no server is a dangling toolset. The API rejects the agent definition in both cases, because each declared server needs an `mcp_toolset` pointing at it and each `mcp_toolset` must point at a declared server.

The string `"wiki"` does two jobs. It is the link between the arrays, since `mcp_server_name` must match the server's `name`. It is also surfaced on MCP tool events in the session event stream, so a descriptive name makes those events easier to attribute. The second server could not have been called `"github"`, because names must be unique within `mcp_servers`.

Repeating the two edits extends the agent further, up to the limit of 20 MCP servers per agent. These URL declarations do not carry over to Amazon Bedrock, where AgentCore Gateways replace server URLs.